A teacher at a small school uses a homemade math curriculum and would be confused by routine names borrowed from a program she has never taught.

Anthropic's `k12-lesson-differentiation` skill includes a curriculum-terminology check for this. If Illustrative Mathematics (IM) is not confirmed as the curriculum, Claude is told to scan its working notes before proceeding and verify they contain zero mentions of "Illustrative Mathematics," "IM," any MLR name (MLR 1–8), "Compare and Connect," "Stronger and Clearer Each Time," or any IM lesson or activity title. Any that remain are removed. The rule is that a teacher who has not confirmed IM must not receive IM-specific terminology in any tier document, in the teacher plan, or in chat. It is the same rule as the Copyright guardrail in the skill's SKILL.md.